**Mid-conversation system messages and four other fully eligible features**

Mid-conversation system messages (`role: "system"` messages on `/v1/messages`) are a request-shape capability of the Claude Messages API. They flow through the standard inference path, and nothing is stored server-side after the response. They are eligible for HIPAA readiness and for zero data retention (Legacy ZDR and the beta Enterprise Frontier Safeguards ZDR). So are citations, search results (the `search_results` source), data residency (`inference_geo`) and token counting (`/v1/messages/count_tokens`), which counts tokens before you send a request.